# Seeding a session with `initial_events`

A session in Claude Managed Agents (beta, header `managed-agents-2026-04-01`) is a run of an agent inside an environment. Without `initial_events`, getting it working takes two requests: one creates the session and a second posts a `user.message`. The `initial_events` parameter of `sessions.create` merges these. When the list is non-empty, the agent loop starts as part of creation, and the session that comes back is already on its way to the `running` status. In the Anthropic Python SDK the parameter needs `anthropic>=0.118.0`.

The example creates a cloud environment and seeds a session for `coordinator`, an agent created earlier with `client.beta.agents.create`:

```python
BETAS = ["managed-agents-2026-04-01"]

env = client.beta.environments.create(
    name="curriculum-studio",
    config={"type": "anthropic_cloud", "networking": {"type": "unrestricted"}},
    betas=BETAS,
)
session = client.beta.sessions.create(
    agent=coordinator.id,
    environment_id=env.id,
    title="Unit plan: water cycle, grade 7",
    initial_events=[
        {
            "type": "user.message",
            "content": [{"type": "text",
                         "text": "Plan a one-week unit on the water cycle."}],
        }
    ],
    betas=BETAS,
)
```

## What the array accepts

Two event types are allowed: `user.message` and `user.define_outcome`. The array holds at most 50 events, and they are processed in the order given.

Validation treats the array as a unit. One failing event means that no session is created at all, so there is never a partly seeded session.

## Grading from the first turn

A `user.define_outcome` event asks for the session's work to be graded against a rubric. Placing it in `initial_events` sets up that grading from the start. Two constraints apply: the event must include a rubric, and a create call can carry only one such event.